**Asking for novel titles as typed JSON in Java**

To get famous late twentieth century novels back as a list of strings, a Java program can use Claude structured outputs, which fits the reply to a schema derived from a class. This version also skips the SDK's local schema check through `JsonSchemaLocalValidation.NO`:

```java
import com.anthropic.core.JsonSchemaLocalValidation;
// ...

static class BookList {
    public List<String> books;
}

void main() {
    StructuredMessageCreateParams<BookList> createParams = MessageCreateParams.builder()
        .model(Model.CLAUDE_OPUS_5_6)
        .maxTokens(2048)
        .outputConfig(BookList.class, JsonSchemaLocalValidation.NO)
        .addUserMessage("List some famous late twentieth century novels.")
        .build();
}
```

What `build()` produces here is a `StructuredMessageCreateParams<BookList>`.